Making data readable and actionable by humans or machines is the goal that one third-party README in the Claude Cookbooks repository attaches to a set of four capabilities. Those capabilities are speech-to-text, text-to-speech, text-to-text and language intelligence. The company said to provide them is Deepgram, which the README at third_party/Deepgram/README.md in anthropics/claude-cookbooks calls a foundational AI company.